Most of the time, according to the Claude for Manufacturing README, connecting an unsupported system requires no building, because the vendor quietly ships an MCP server that an admin can switch on. That possibility is therefore checked first, not last. However the system is reached, its data lands in the shared dataset that the plugin's other skills read. The README also states that credentials never touch the conversation and that the user is told, ahead of handover, exactly how the connection will eventually break. These behaviors describe the `custom-connector` skill.